A go-to-market (GTM) motion, in Anthropic's Founder's Playbook, requires more than new systems and processes; it also needs a brand voice and story for talking about the product. Scale-stage startups need that story to reach individual new users and entire target audiences like investors and enterprise buyers. The guide adds that the GTM function doesn't have to be large to be effective, and that the same AI infrastructure that built the product can bootstrap bringing it to market.